# Case Walkthrough: A Support Product Still on Claude Sonnet 4.6

Consider a team whose Claude API workload has two parts: live support chat, and an overnight job that summarizes closed tickets. Both run on Claude Sonnet 4.6, and the team wants to spend less.

**First split: who is waiting?** A customer sits in front of the chat, so chat requests stay on the interactive path. Nobody waits on the overnight summaries, so they go through the Batch API, which halves the token price in exchange for results within 24 hours. That single question settles the routing.

**Second step: pick a starting point among the tradeoff levers.** Five controls decide where one model lands between cost and intelligence:

1. model choice
2. effort
3. re-running failures at a higher setting
4. budgets and caps
5. an elapsed-time clock

The starting rule depends on whether the model has a newer version. Claude Sonnet 4.6 does, so the team tests the upgrade on its own tasks first. A team already on the newest version of its model would instead open with an effort sweep, trying several effort levels on that model.

**Third step: audit before judging the upgrade.** A prompt audit checks prompts for text written for a different model, and the team's prompts were written for Claude Sonnet 4.6. Anthropic measured a move from Claude Sonnet 4.6 to Claude Sonnet 5 on a support-desk evaluation: auditing brought the cost per ticket down while accuracy stayed level. The team runs `/claude-api prompt-audit` in Claude Code so that its comparison uses prompts suited to the new model.